Each Friday, a telehealth scheduling company's script downloads its whole Claude cost report and discards every labeled row, just to find spend that lacks a budget code. This week it also flags a project whose code was corrected an hour ago.

The codes are project tags in the Usage and Cost Analytics API, where reports by project and project tag are in beta under the header `analytics-usage-cost-2026-08-24`. The discarding step is unnecessary: the request can filter for usage with no value, which lists only the rows that have no tag value.

As for the corrected project, a report can show the previous value or no value when a project tag was changed recently. The developer should check the report again later. A recent change is not the only possible cause, so a lasting mismatch needs further investigation.